Verification codes sent by text message show up as the value `"sms"` in Anthropic's Compliance API activity feed, which is served by `GET /v1/compliance/activities`. The only other listed value for the kind of two-step verification method is `"unspecified"`, although further values may be introduced later, so a parser should be ready for one it hasn't seen. The field holding this value is `method_type`, found on both `two_step_verification_method_added` and `two_step_verification_method_removed` activities. A fragment for a text-message method looks like this:

```json
{
  "type": "two_step_verification_method_added",
  "method_type": "sms"
}
```